**Timeline: when Claude for small business does its work**

Workflows in Anthropic's Claude for small business are prepared tasks that an owner sets up once and that then run on the owner's schedule. This timeline places several of them at the moments when they can run.

**Monday, 6:30.** A brief lands in Slack without the owner asking for it. It covers four things: cash, weekend sales, the week ahead, and the one item that needs attention that day. It repeats every Monday.

**On the owner's schedule.** Routine tasks run whenever the owner has set them to. Anthropic's examples are follow-ups, overdue invoices and reorders, which Claude keeps track of.

**9pm, when an inquiry arrives.** The lead-response workflow can operate at all hours. A prospect who writes at 9pm gets a reply offering two real meeting times, and these land in the business's CRM (customer relationship management system) before the owner wakes up. How often Claude asks for approval is the owner's choice.

**Month-end.** An owner can schedule a workflow for the end of the month, which suits closing the books. In that workflow Claude can check the company's books against Stripe and Shopify and flag anything odd. It can also explain the month in plain English, giving the owner something to share with an accountant.